A technical writer is making her first Claude Code slash command. It should ask a few questions and then save a settings file, and she is unsure what to put in the block at the top of the command file.

That block is the YAML frontmatter. The example commands in the interactive-commands reference of the command-development skill (plugin-dev plugin, anthropics/claude-plugins-official) list `AskUserQuestion`, the tool that asks the questions, in the `allowed-tools` field alongside the tools that act on the answers. The example that generates configuration pairs it with `Write`:

```markdown
---
description: Multi-question configuration
allowed-tools: AskUserQuestion, Write
---
```

The example that deletes cached data after a confirmation pairs it with `Bash`:

```markdown
---
description: Command with confirmation
allowed-tools: AskUserQuestion, Bash
---
```

Her command creates a file, so the first form matches her case.